**Reviewing a diff that moves our Claude API `cache_control` breakpoints around. The author says costs will drop. What should have come with it so I don't have to take that on faith?**

A cache probe should ship alongside the caching diff. It is a scratch script for your stack that sends one representative request twice, byte-identical, prints `input_tokens`, `cache_creation_input_tokens`, `cache_read_input_tokens` and `output_tokens` for both, and exits non-zero when the second request's cache read is zero. With it in hand, you run the script on the old code, apply the diff, run it again and compare the meters yourself. Each of those runs spends real tokens and may execute the project's tools, so choose a scratch environment if the tools mutate state.